Gareth deletes the line that sets how an agent's tools ask for approval, assuming the old setting will simply stay. He wants to know what the agent gets instead.

Since Anthropic Terraform provider 0.2.0 (2026-12-15), a `permission_policy` that the configuration leaves out of a toolset on `anthropic_beta_agent` means the default:

- `always_allow` for `agent_toolset_20260401`
- `always_ask` for `mcp_toolset`

A tool that the configuration lists in `configs` takes the policy of its toolset's `default_config`. Nothing changes for the tools of a `configs` that the configuration leaves out.

Gareth's assumption matched the earlier behaviour, in which a deleted line stayed in force and a later edit to `tools` reset the policy without the plan saying so. To keep approval prompts, he puts the line back:

```hcl
permission_policy = { always_ask = {} }
```